**Q: Budget skill in OpenAI Ads Optimizer: can it spend money or touch my campaigns?**

According to Automations.app's listing, it does neither. The `budget-pacing-scenario` skill constructs bounded hypothetical spend scenarios, and it does so without initiating payments or changing campaign settings. The scenarios are what-if constructions kept within limits, so no payment starts and your campaign settings stay as they are. This skill is one of 19 in OpenAI Ads Optimizer by Automations.app, a Claude marketplace plugin of independent educational skills for OpenAI ChatGPT Ads, which is not affiliated with or endorsed by OpenAI.